Four tools are enabled for the agent in the Sentry triage quickstart for Claude Managed Agents, which ranks Sentry issues and can ask Seer for root-cause analysis. They are `search_issues`, `search_events`, `get_sentry_resource` and `analyze_issue_with_seer`. The agent's configuration provides them by combining `mcp_servers` with a fail-closed `mcp_toolset`.